Between five and ten peers, the target company and then a statistical summary fill the rows when Anthropic's initiating-coverage skill compares a company with similar firms. Ten columns run across the top: Company, Ticker, Market Cap ($B), EV/Revenue for the last twelve months (LTM) and next twelve months (NTM), EV/EBITDA on LTM and NTM bases, P/E on an NTM basis, Revenue Growth and EBITDA Margin. This layout is the expected format for Table 5, Comparable Companies, in Task 5 of the skill, part of the anthropics/financial-services repository's equity-research plugin.